A boutique owner keeps her shop's look saved in Canva and wants her reports to use it. She does not want to answer the same question every time a report is made.

Anthropic's small-business plugin asks only once. The first time one of its skills delivers to Canva under the `canva` output preference, it runs `list-brand-kits` through the Canva connector. It then asks the owner which brand kit to apply, and choosing none is an allowed answer. The skill records the chosen kit's name and id in the business profile as the `Canva brand kit` line.

Later runs read that line and pass the stored id as `brand_kit_id` without asking again. The boutique owner picks her kit on the first delivery, and subsequent Canva Docs from the plugin's skills use the recorded id.